**Q: I've never touched Claude and I don't write code. I assume I'd be lost in the Anthropic and Tenex "Cyber 101" workshop?**

That assumption is mistaken. "Claude for Security Leaders: Cyber 101 Virtual Workshop with Tenex" is an introductory session, and its description says that you don't need to have used Claude before and that no coding experience is needed.

The session runs in three stages. It opens with the big picture, moves to a live demo of Claude Security, and then has attendees work alongside the presenters. The stated result of that hands-on work is a triage workflow, meaning a way to sort and prioritize security findings, that you can use with your team the next day.